A recycling hauler builds its cluster manifests with Kustomize, among them the connection behind a pickup-scheduling assistant. The developer opens a repair step, sees nothing written for his tool, and starts improvising.

There is a rule for this in Claude Enterprise MCP tunnel repairs. An install managed with Argo CD or with `kubectl apply`, which includes Kustomize, follows the Helm instructions wherever its tool has none of its own. Where the tool does have its own, those are the ones to use: running setup again, for example, has separate Argo CD steps.

One consequence of his tool matters before he tries any setup repair. With `kubectl apply`, the certificate option has to be your own server certificate, and setup doesn't run under that option. A rerun of setup is therefore not a fix for the hauler's install.